Semgrep's benchmarking turned up a counterintuitive result about configuring Claude for security work, as reported in Anthropic's case study. The company said: "We found that giving Claude more tokens for 'thinking' actually made it overly cautious about security issues, becoming too conservative in its assessments." The quotation does not specify a version, and Claude 3.7 Sonnet is the one the case study names. Insights like this one let Semgrep fine-tune Claude's parameters for security tasks.